The `bedrock:` prefix marks the IAM names for Amazon Bedrock's `bedrock-runtime` endpoint in a policy that blocks long-term bearer tokens (Amazon Bedrock API keys, which can call Claude without request signing). The Deny statement for this endpoint denies `bedrock:CallWithBearerToken` and sets `Resource` to `*`. It applies `StringEquals` so that `bedrock:bearerTokenType` must equal `LONG_TERM`. The `bedrock-mantle` endpoint has different names and gets a separate statement. Blocking covers use of the tokens, not their generation.